Reading the event stream of a car-rental price tracker, a developer sees the lead agent hand "check airport rates" to a helper and then move straight on, with no rates in hand. It looks like a lost result, and the developer considers adding a wait loop.

Nothing was lost. In a Claude Managed Agents multiagent session (beta header `managed-agents-2026-04-01`), delegation does not block. When the coordinator, the agent that delegates, spawns a subagent, the spawn returns immediately. The subagent works in its own thread, and its report reaches the coordinator in a later turn. Threads run in parallel in the same container, so several cities can be checked at the same time.

No orchestration code is needed: the client creates one session and reads one stream. The coordinator's `system` prompt can reflect the timing, for example: "Start one helper per city, then build the comparison table after their reports arrive."